**Q: I assumed I have to raise `otlpDesktopLogLevel` to `info` to see successful EDR installs from Claude Desktop, since the default is `error`. Right?**

Only on older versions. Before Claude Desktop 5.1231.0, the `lam_vm_edr_extension_install_completed` event needs `otlpDesktopLogLevel` set to `info` or `debug`. From 5.1231.0 on, your OpenTelemetry collector receives both EDR (endpoint detection and response) install events, the completed one and `lam_vm_edr_extension_install_failed`, at every level except `off`. That includes the default, `error`, even though the completed event carries `info` severity. So on a current build you can leave the default alone. If some devices still run a version earlier than 5.1231.0, use `info` or `debug` on those to see their successful installs.